One extra step comes before a person's very first spoken prompt in the Claude app on iOS or Android: choosing a language. This selection sets the preferred language for dictation, the feature that converts speech into a written prompt. A user who picks English at the start and later wants to dictate in French, which is in beta, can switch the language in Settings.